Two calls to Wei's calendar server fail with the same JSON-RPC code, `-32602`. One had a mistyped tool name and the other had a bad argument, and he has been reading raw responses to work out which is which.

The MCP Inspector separates them for him. A `tools/call` rejected with `-32602` renders as a distinct error panel, and this holds on either protocol era: legacy (before MCP's 2026-07-28 revision) or modern (as of it).

The panel reads "Unknown Tool" when the error message names a tool that the server does not list. Every other `-32602` gets the "Invalid Parameters" panel. Since both cases share one error code, the Inspector reads the message to tell them apart, so the wording his server returns decides which panel appears. Any other error code renders as a generic failure instead of one of these panels.